**Q: Stateless MCP server plus third-party OAuth tokens from URL mode elicitation. Possible?**

No, that combination needs a stateful server. In the 2026-07-28 Model Context Protocol (MCP) specification, an MCP server that obtains third-party tokens through URL mode elicitation, the mode that directs users to an external URL, is responsible for storing and managing those tokens. The client cannot hold them for you, because the server MUST NOT transmit such credentials to the MCP client.

Elicitation in general does not require user state when the multi round-trip requests mechanism is used, so third-party tokens are a specific case where state becomes necessary. Stored state MUST be securely associated with individual users, and its storage MUST be protected against unauthorized access.